**Our finance dashboard only cares about monthly caps. Can the spend limit report skip the daily and weekly stuff?**

Use the `period[]` query parameter. On the Claude API's List Effective Spend Limits endpoint, available to Claude Enterprise organizations only, it restricts the report to the limit periods you name. The allowed values are `"daily"`, `"weekly"` and `"monthly"`, and the array takes up to 3 items.

```bash
curl -G https://api.anthropic.com/v1/organizations/spend_limits/effective \
    --data-urlencode 'period[]=monthly' \
    -H 'anthropic-version: 2026-10-21' \
    -H "Authorization: Bearer $ANTHROPIC_API_KEY"
```

The parameter is optional. Leaving it out returns one row for every period in which each member resolves a spend limit, which is why an unfiltered call can mix daily, weekly and monthly rows.